**Endpoints and regions in the Anthropic TypeScript Vertex SDK**

The Anthropic TypeScript Vertex SDK, Anthropic's TypeScript package for Google Vertex, gained three endpoint and region additions in separate releases. Version 0.13.0 (2025-08-05) added support for the global endpoint. Version 0.15.0 (2026-04-03) added support for the US multi-region endpoint. One week later, version 0.16.0 (2026-04-10) added the Vertex EU region.